**What does a `talent-scan` report cover? Asking about the chief of staff agent in claude-cookbooks.**

Six items. The `talent-scan` command, part of the chief of staff agent example in Anthropic's `anthropics/claude-cookbooks` repository, instructs Claude to analyze and report on this numbered list:

```
1. Talent availability in target markets
2. Competitive salary ranges
3. Required skills and experience levels
4. Estimated time to hire
5. Recommended sourcing channels
6. Top candidate profiles (if using GitHub)
```

The first five carry no condition. The sixth is conditional: the command asks for top candidate profiles only if GitHub is being used. Between them, the items address who is available, what the roles pay, what skills and experience are needed, how long hiring may take, and where to look for people.